In a crime-novel editing tool, declined Claude requests are resent to a second model. The Python developer's stopwatch function never prints a separate duration for that resend, though it times each original request.

The cause is position. The Anthropic SDK's refusal-fallback middleware resends a request declined with `stop_reason: "refusal"` through `client.beta.messages` to a fallback model. That second request passes only through middleware registered after the refusal-fallback middleware. Anything listed ahead of it does not run on the fallback request, and the stopwatch was listed first.

Moving it fixes the gap. Below, `refusal_fallback` is the developer's variable holding the built-in middleware, and `timing_middleware` is the stopwatch.

```python
client = Anthropic(middleware=[refusal_fallback, timing_middleware])
```

With this order the stopwatch also runs on the resend. On a streaming request there may be no resend to time, because the refusal can be returned as it is.